Priya maintains a script that generates configurations for dozens of agents at a logistics company. Some agents need a long list of capabilities and others need none. She wants to know how long the list may get, and whether the `null` her script emits for the empty case is safe.

Her agents run on Claude Managed Agents on Amazon Bedrock, a beta API, and are created with `POST /anthropic/v1/agents`. The capabilities go in the `tools` body parameter, an array of the tool configurations available to the agent. It holds at most 256 entries. The parameter is optional, and null is treated as an empty array, so her script needs no special case:

```json
{
  "name": "route-summarizer",
  "model": "us.anthropic.claude-sonnet-5-5",
  "execution_identity": {"type": "aws_role", "role_arn": "<role ARN>"},
  "tools": null
}
```

Priya adds a check that stops the script when a list exceeds 256 entries.